**Q: Why does the HTTP version of the Managed Agents MCP server (TypeScript) give me 421 or 403?**

Both come from header checks in `src/server-http.ts` of the anthropics/claude-quickstarts server. It answers 421 unless the `Host` header is one it was told about: the loopback names by default, or those in `ALLOWED_HOSTS`. It answers 403 to any request that carries an `Origin` header not in `ALLOWED_ORIGINS`. Server-to-server MCP clients send no `Origin`, so that second check only stops browsers. Together the two checks close DNS rebinding against a server running on your laptop. In that attack, a web page you visit resolves its own hostname to `127.0.0.1` and talks to your local port.